A release engineer, Kenji, backports a bug fix to a branch called `release-4.2`. Pull requests into the default branch show who still has to approve, but his backport shows no such check, and he wonders whether the integration failed.

Claude Approvals, the GitHub pull request check behind that status, can be absent because of how its policy is set. When the policy is in observe mode and the pull request targets a branch other than the default branch, no check is expected. The exception is a pull request that changes a policy file or a classifier file.

A second case applies when the policy is enforced: if no rule covers any file that the pull request changes, the check can also be missing. Kenji should find out which mode the policy uses, then compare his target branch and changed files with these two cases.